**Turning on Skill and plugin security scanning**

**Skill and plugin security scanning** is the switch that enables skill scanning, the check for malicious content, in a Claude Enterprise organization. To enable it:

1. Go to Organization settings > Plugins & skills and select the "Policy" tab.
2. Turn on **Skill and plugin security scanning**.

Organizations with custom roles can further define who scanning applies to. A role capability with the same name is turned on for the roles that should have access to skill scanning. CMEK, ZDR, and HIPAA configurations don't support scanning.